An error handler that needs to catch a badly formed fallback configuration can watch for one status code. On the Claude API, where server-side fallback is in beta and retries refusals on the models set in `fallbacks`, a forgotten beta, a duplicated model, an overlong list, a disallowed fallback model and a field that an entry may not set are reported alike: as a 400 response of type `invalid_request_error`. For example, an overlong list produces this message:

```text
fallbacks: List should have at most 3 items after validation, not {count}
```